A friend who likes your water tracker can't receive a copy of it if Claude built it as an iPhone or iPad widget. Neither the app nor the web offers sharing, and a link that you copy opens only for you. The friend's option is to ask Claude to make a widget of their own. This limit applies to custom widgets in Claude for iOS, a beta feature for Pro, Max, and Ultra plans.